# Decision Guide: Read the Patent Number First

In patent mode, the `infringement-triage` skill (ip-legal plugin, `anthropics/claude-for-legal`) tells Claude to check the asserted patent's number before any other step, because the prefix decides the analysis.

**No `D`, `RE` or `PP` prefix: utility patent.** Route to the freedom-to-operate (FTO) skill for the detailed framework:

```
/ip-legal:fto-triage
```

Patent mode mirrors that skill. It uses the same claim charts, doctrine-of-equivalents flag and all-elements rule, but applies them to an accused product instead of one's own.

**`RE` prefix: reissue patent.** Treat it as the utility patent it reissued, and flag the defenses specific to reissues: intervening rights under §252, the recapture rule and the original-patent requirement.

**`PP` prefix: plant patent.** This is a separate regime under 35 U.S.C. §161 for asexually reproduced plant varieties. The skill does not analyze plant patents, so the matter goes to plant-patent counsel.

**`D` prefix: design patent, 35 U.S.C. §171.** An example number is `D712,345`. Three utility-patent steps are off limits: building a claim chart, running doctrine of equivalents and mapping element by element. A design patent has one claim, defined by its drawings, and the skill calls charting a figure as though it were a utility element list "wrong doctrine." Two further flags belong to this branch:

- *Scope.* Only ornamental features are protected. Where the similarity lies in features dictated by function, the overlap may fall outside the patented scope.
- *Damages.* Under 35 U.S.C. §289 they are the infringer's total profits on the "article of manufacture," either the whole product or a component (*Samsung Electronics Co. v. Apple Inc.*, 580 U.S. 53 (2016)). This is separate from utility-patent reasonable-royalty or lost-profits analysis. It is specialist work, to be flagged and not computed.